**Pasting the whole change note per round**

*For each round of my Claude API eval hillclimb I planned to print `change.md` in full on my extra results page (not `report.html`), and add a few telling transcript lines of my own choosing. Reasonable?*

Scale back both parts. A hillclimb round tries a change and scores it, and `change.md` is the note that describes the change. The page documents a round with two items: the first line of `change.md` and the round's diff. Transcript quotes are not yours to select. The page may reproduce transcript lines only where `change.md` has already quoted them, and test-split (held-out) transcripts are never quoted at all. Other transcript material is reached through links.